Lena switches between having Claude Code plan and letting it accept edits, and she sometimes misreads which state she is in. She has resorted to a sticky note on her monitor as a reminder to check.

A Claude Code custom theme, a JSON file in `~/.claude/themes/`, can give each mode indicator its own color through these `overrides` tokens:

- `planMode`: plan mode accent and plan messages
- `autoAccept`: accept-edits mode accent
- `ide`: IDE connection indicator
- `fastMode`: fast mode indicator
- `effortUltra`: the `ultracode` tag on the input box border while ultracode is on

```json
{
  "name": "Modes",
  "base": "dark",
  "overrides": {
    "planMode": "#38bdf8",
    "autoAccept": "#f43f5e",
    "ide": "#34d399",
    "fastMode": "#fbbf24",
    "effortUltra": "#c084fc"
  }
}
```

Once she picks Modes in `/theme`, planning shows blue and accept-edits shows red. The auto mode indicator is different: it takes its color from the `warning` token.